**Q: Concurrency matters a lot in our stack. Do Anthropic's SDKs force one async style on every language?**

They don't; each Anthropic client SDK for the Claude API follows the conventions of its own language. In Python you choose between a sync client and an async client, and the SDK uses Pydantic models. Java handles async work through `CompletableFuture` and uses the builder pattern. Go offers context-based cancellation along with functional options. The Rust SDK, which is in beta, provides an async client with typed requests and typed errors. A Java team and a Go team calling Claude can each work in the style they already know, and both SDKs include built-in streaming, retries, and error handling.